The support widget of a bicycle-repair chain shows "thinking" indefinitely for a returning customer whose history the agent normally loads. The developer scans the conversation's events for an error and finds none.

One failure in Claude Managed Agents (beta) looks exactly like this. A self-hosted worker, the process on your server that claims sessions, mounts any attached memory stores when it claims one. If a mount fails, the worker records the failure in its own log and fails the work item, meaning the queued job for that session. The session emits no error event and remains idle.

The place to look is therefore the worker log on the host. Messages such as `cannot create the memory store's folder` or `the work item carried no sessions token` point to the specific cause.